`Turn.attachments` in the hillclimb state schema (v2) is an optional array of `Attachment` objects on a single transcript entry. It holds artifacts that were produced or consumed at that turn, and the eval report renders them below the turn's content. Files the model wrote, generated plots and similar outputs belong in this field.

```json
{
  "role": "assistant",
  "content": "Here is the plot.",
  "attachments": [{ "kind": "image", "ref": "outputs/plot.png" }]
}
```